For a behavior change in the Anthropic SDK for Rust to pass review cleanly, it needs a test that fails beforehand and passes afterward, and it must not remain in effect when the feature introduced by the pull request is turned off. Where the same logic appears in several places, fixing only a single copy is likewise a problem. Reviewers label each of these "Important", as directed by REVIEW.md in the anthropic-sdk-rust repository.